**Q: I'm curious what a really tough engineering job looks like at a Claude customer. What was the hardest thing League's engineers gave it?**

According to League CEO Dan Galperin, it was a system that fixes underperforming AI agents on its own. League, a healthcare software company, builds AI agents into the member experiences it ships, and an internal system scores how well each agent performs. A bad score showed that something was off but not how to fix it, so an engineer had to rewrite the agent's prompt by hand and guess.

League's team set out to close that loop by building, with Claude, something that reads the scores and rewrites the prompt itself. Galperin said the manual guesswork is gone: a failing agent now gets its prompt rewritten automatically.